Permanent Ban is level 4, the last of the four enforcement levels in the Code of Conduct of anthropics/claude-code-playground. It applies when someone demonstrates a pattern of violating community standards, including sustained inappropriate behavior, harassment of an individual, or aggression toward or disparagement of classes of individuals. The consequence is a permanent ban from any sort of public interaction within the community.